**Handed three independent tasks to background Claude Code sessions. How do I tell which one is stuck waiting on me?**

Run this command:

```
claude agents
```

It opens agent view, a single screen for dispatching and monitoring Claude Code sessions that run in the background. The screen shows every session, the state each one is in, and which sessions need your input, so the one waiting on you is visible without opening all three. Agent view is a research preview. It suits your situation, in which the tasks are independent, you want status at a glance, and you plan to step in only when a session asks for you.